**`thinking` and `redacted_thinking` blocks when a helper thread is rebuilt**

`thinking` and `redacted_thinking` blocks already in a conversation turn invalid when `system` or `tools` changes, on Claude Fable 5.2, Claude Mythos 5.2, Claude Fable 5.1, Claude Mythos 5.1, Claude Opus 5.6, Claude Opus 5.5, Claude Sonnet 5.6, Claude Sonnet 5.5 and Claude Haiku 5.5. With the SDK helper for message threads (beta), such a change goes through a new or forked thread, and its create request can fail with a 400. A fork retains the blocks. To drop them, take the helper's `params`, strip the blocks from `messages`, and start the thread from that.